Someone archives an environment that a weekly agent schedule still points to, and the next firing in Claude Managed Agents (beta) starts no session. A record with `"type": "deployment_run"` is written anyway. It lists `id`, `deployment_id`, `created_at`, the `agent` with its `id` and `version`, and a `trigger_context` like `{"type": "schedule", "scheduled_at": "2026-05-09T00:00:00Z"}`. Next to `"session_id": null` sits an `error` whose `message` says the environment is archived and whose `type` is `environment_archived_error`.